# Collaborate Mode in Zoom Apps

Anthropic's knowledge-work-plugins repository on GitHub contains a Zoom plugin under `partner-built/zoom-plugin`. It is a Claude plugin for planning, building and debugging Zoom integrations. One of its skills, `zoom-apps-sdk`, ships an example guide on Collaborate mode, a feature of Zoom Apps.

The guide defines Collaborate mode as real-time shared app state across all meeting participants and compares it to a familiar tool: "like Google Docs for Zoom Apps". Participants share one app experience at the same moment, and a change made by one user is seen by everyone in real time.

A session begins with the host. In the Zoom Apps SDK, imported as `zoomSdk`, the host calls `await zoomSdk.startCollaborate({ shareScreen: true })`, and the `shareScreen: true` option shares the app screen as well. The app follows changes in the collaborate state by registering a listener for the `onCollaborateChange` event.

For keeping the app's data in step between participants, the guide sets out three state synchronization patterns:

1. Server relay with Socket.io.
2. SDK message passing with `connect()` and `postMessage()`.
3. CRDT with Y.js.

Synchronization often needs a room identifier, a value that tells instances of the app which shared space they belong to. The SDK supplies one:

```javascript
const { meetingUUID } = await zoomSdk.getMeetingUUID();
```

This UUID is unique per meeting instance and consistent across all participants. Those two properties let it serve as a Socket.io room, a Y.js document name or a Redis key.